**Q: I've been reading through the litigation-legal plugin, and I suspect the rules on quotes and pinpoints in brief-section-drafter are copied from somewhere more central. Is that so?**

It is. In the litigation-legal plugin of Anthropic's claude-for-legal repository, the canonical statement of the two record-fidelity rules lives in the shared guardrails of the plugin's `CLAUDE.md`. The first rule is that verbatim quotes from the record must be verbatim. The second is that a pinpoint cite, a citation to a specific page or passage, must support the whole proposition.

The brief-section-drafter skill repeats both rules, and it gives its reason: the skill "is the most common place the rule gets tested." It says the two rules govern every citation and every quotation in advocacy drafting.